**One interpretation built, and the assumption stated**

A request such as "add sorting to the results list" could mean several things, and covering every meaning enlarges the change. A narrower outcome is a single implementation, chosen because the task's wording and the surrounding code point to it most directly, with the assumption written into the final summary and the alternatives left unbuilt. That handling of unclear tasks is part of Anthropic's suggested scope prompt for Claude Fable 5.1, the instruction that limits changes and tests to what was requested.